Terminating inner TLS with a user-controlled certificate, validating upstream IPs and routing by hostname are the jobs of one container in an Anthropic MCP tunnel stack, namely Anthropic's proxy, mcp-proxy. Reaching the Anthropic tunnel edge over an outbound-only connection falls to a tunnel agent that sits in the proxy's network namespace, cloudflared. The mcp-tunnels plugin sets up both.